**Briefing: reading a file produced by `portfolio-rebalance-review`**

*For anyone who opens a review or memo written with this skill from Anthropic's Claude for Financial Advisors plugin.*

**Status of the memo.** The rebalance rationale memo is treated as a books-and-records item. The skill keeps Claude out of the output file in the first person, so the file should contain no "I", "me" or "my" that refers to Claude. Anything the advisor shares with a client is to be run through the plugin's `/compliance` skill. Client portfolio and account data is treated as confidential, and the file includes only what the review needs.

**How figures are labeled.** Each drift, risk and concentration figure is required to carry its governing reference, the yardstick against which it is measured. The reference gets its name once, in the form used by the review's Data Note, and that name recurs wherever the figure does. The phrase "no stated reference on file" marks a figure that has none.

**Why there are no verdicts.** Figures are placed within or outside their reference and are not called good or bad. The reason is that the skill makes no suitability or legal determination. Claude is told to surface drift, tax impact and what each change addresses, and never to say that a portfolio is suitable or unsuitable. The weighing belongs to the advisor.

**Why drift may come without trades.** The skill advises against rebalancing simply for its own sake. It holds that drift inside the bands is fine and that the tax cost of a rebalance can be larger than the benefit. Where the two are close, Claude is to show the breakeven.